**Troubleshooting: an agent does not behave as intended in the Claude Console**

*Applies to:* Claude Managed Agents and the Console agent builder, both in beta.

*Symptom:* A newly configured agent produces results that differ from what its developer expected.

*Reproduce it in place.* The Console has an inline session runner, a tester built into the agent page. Start a test session there, send the message that causes trouble, and follow the event stream. Because you never leave the page, this is the quickest check of whether the system prompt and the selected tools give the behavior you planned.

*Review each field.* The builder steps through the whole agent definition, so inspect its parts in turn.

1. **Model and system prompt:** confirm that the right model is picked, then reread the prompt in the full-width editor.
2. **MCP servers:** remote servers are registered by URL, so verify the address. If the agent should act on your behalf, check that you authenticated it.
3. **Tools:** capabilities are extended through the pre-built agent toolset and through MCP tools. Make sure the tool selection includes what the task calls for.
4. **Skills:** see whether the needed skill is attached. It may be an Anthropic skill or a custom one from your organization's library.

*Retest.* After a change, run another test session and compare the event stream with what you expect.